**Help-desk exchange: "Where do I get my key?"**

*Developer:* I'm starting on our C# service, which uses Claude Models on Google Cloud (Anthropic managed). I installed `Anthropic.GoogleCloud` and wrote this:

```csharp
using Anthropic.GoogleCloud;

var client = new AnthropicGoogleCloudClient();
```

I exported an old key as `ANTHROPIC_API_KEY`, and it makes no difference. Can you make me a new one?

*Platform engineer:* There's nothing to make. This Anthropic-operated platform authenticates with Google access tokens, and even the Claude Console has no way to create keys for our organization here. That beta client gets its token from Application Default Credentials, so sign in with `gcloud auth application-default login`.

*Developer:* Would `ANTHROPIC_AUTH_TOKEN` work as a shortcut?

*Platform engineer:* The SDK clients for this platform ignore it, along with `ANTHROPIC_API_KEY` and `ANTHROPIC_BASE_URL`. Take care if you also use the `ant` CLI, though. There, `ANTHROPIC_API_KEY` and `ANTHROPIC_AUTH_TOKEN` outrank the Google Cloud settings and must be unset.

*Developer:* I also need the workspace ID, but I can't get into the Console.

*Platform engineer:* The way in is through the Google Cloud console, and of the predefined roles only `roles/claude.admin` opens it. You have `roles/claude.user`, which is what API calls need. I'll send you the ID, and you can set it as `ANTHROPIC_GOOGLE_CLOUD_WORKSPACE_ID`.

*Developer:* Could I bring over the Admin API scripts from my last team?

*Platform engineer:* Check each call first, because most of the Admin API isn't offered on this platform.